A data engineer, Hui Min, coordinates several Claude Code sessions that pass notes to each other during a warehouse migration. Some notes never arrive, and she wants to know why. When a session's inbox on the same machine discards a cross-session message (one Claude sends to another of your sessions), Claude Code v2.1.238 or later reports it to the sender, with any reasons the recipient gave after a dash:

- `its queue of undelivered peer messages was full`: the recipient already held as many undelivered messages as its queue allows.
- `you sent faster than that session accepts`: messages exceeded the rate the recipient accepts from one sender.
- `it repeated your previous message`: it was identical to one sent to that recipient shortly before.
- `a relay loop between sessions was cut`: it continued a long reply chain that can be cut off, such as one including a session beyond this machine.

A line can list more than one.